Two teammates, Yuki and Farid, each wrote a Claude Code add-on. Yuki's offers a ticket lookup function, and Farid's calls it. When the ticket system is slow, Farid's code gets an error saying something did not answer.

Both add-ons are mods, plugins with event hooks, and Yuki added her method in an `engine.create` hook. A call to a method that another mod added this way has a timeout of at least 10 seconds. Async generator methods are the exception to this timeout. A call that times out rejects with a reason ending `did not answer within <n>ms`, where `<n>` is the limit.

Farid should handle the rejection and can read the limit from the reason text. Yuki can avoid the timeout by making her method answer within 10 seconds.